Priya maintains a small Python service that asks Claude for data and keeps crashing on `json.loads`, because replies arrive wrapped in friendly sentences. She wants to know which prompt-level fixes exist.

The Claude Cookbook recipe "Prompting Claude for JSON mode", published March 3, 2024 and run on the legacy model `claude-haiku-4-5`, recaps four techniques that need no constrained sampling:

1. String parsing pulls the JSON out of the surrounding text.
2. A partial assistant message, called prefill, removes the preamble. Only Claude Haiku 4.5 accepts it, and it rules out chain-of-thought reasoning before the JSON.
3. A stop sequence cuts off text after the JSON.
4. XML tags around each JSON output make collection easy in complex prompts.

Tags and stop sequences work on every model. If Priya needs guaranteed schema conformance on a current model, structured outputs (`output_config.format`) provides it.